The test `"stop_sequence" not in response.model_fields_set` tells you why a field in an Anthropic Python SDK response reads as `None`. It is true when the Claude API left the field out and false when the API sent it as `null`. Run it after an `is None` check, since a documented field is `None` in both situations.

```python
from anthropic import Anthropic

client = Anthropic()

response = client.messages.create(
    model="claude-opus-5-6",
    max_tokens=1024,
    messages=[{"role": "user", "content": "Hello"}],
)
if response.stop_sequence is None:
    if "stop_sequence" not in response.model_fields_set:
        print("field was not in the response")
    else:
        print("field was null")
```